A contract-review product feeds very long agreements to Claude Opus 5, caches a shared preamble, and adds new instructions partway through a review. Before moving traffic to `claude-fable-5-2`, the lead engineer asks how much of this foundation must be rebuilt.

These parts stay. Claude Fable 5.2 uses the same Messages API and tool use patterns as Claude Opus 5. The context window remains 1M tokens, and the maximum output remains 128k tokens. Prompt caching keeps its 512-token minimum, so a preamble long enough to cache on one model is long enough on the other. Mid-conversation system messages, the `role: "system"` messages that change instructions during a session, carry over as well.

Limits carry over along with capabilities: the restrictions on prefill and on sampling parameters also apply to Claude Fable 5.2. The engineer's effort belongs on actual differences, such as always-on thinking and the rejection of forced `tool_choice`.